A product designer wants to restyle the panel that appears when the research assistant finishes a report, without breaking how the browser displays it.

Two files in the Chat SDK × Claude Managed Agents quickstart (`managed-agents/chat-sdk` in anthropics/claude-quickstarts) matter for her change. `src/card.tsx` defines the "brief ready" card, written in JSX, along with its web fallback. `src/brief.ts` defines the shared card and trace formats: what the server writes and what the page renders. A trace is the collapsible record of a turn's tool calls that stays in the transcript.

For the card itself, she starts in `src/card.tsx`, remembering that the web fallback sits in the same file. If she needs to change the format passed from server to page, she goes to `src/brief.ts`, since both sides use what it defines. The chat page itself lives in `web/`.